**Q: To clean up old access in Claude for Government, I switched off the Analytics API setting. That wipes out the existing API keys, right?**

It doesn't. Turning off the **Compliance API**, **Analytics API**, or **Tenant usage keys** setting doesn't revoke any keys. A key that you haven't revoked works again once the setting is back on, so anyone still holding an old key would regain access at that point.

To end a key's access permanently, revoke it. For keys created in the organization admin portal, go to **Settings > Admin API keys** and click **Revoke** in the key's row. A tenant administrator revokes keys created in the tenant admin portal from that portal.